**Q: Using Claude on Google Cloud, the Anthropic-managed kind. Where do my project and workspace go when I delete a file, and what do I authenticate with?**

Both the project and the workspace ID go in the URL, and the bearer token is a gcloud access token. The Delete File request (beta API reference) on Google Cloud, Anthropic managed, is:

```bash
curl https://claude.googleapis.com/v1/projects/$ANTHROPIC_GOOGLE_CLOUD_PROJECT/locations/global/workspaces/$ANTHROPIC_GOOGLE_CLOUD_WORKSPACE_ID/invoke/v1/files/$FILE_ID \
    -X DELETE \
    -H 'anthropic-version: 2026-10-21' \
    -H "Authorization: Bearer $(gcloud auth application-default print-access-token)"
```

The host is `claude.googleapis.com`, the location segment is `global`, and the usual `/v1/files/$FILE_ID` path follows `/invoke`. Your shell runs `gcloud auth application-default print-access-token` and places the resulting token in the `Authorization` header.